Teaching a weekend coding workshop, Emeka has students building three autonomous helpers for a Claude Code plugin: one that only inspects code, one that writes code and one that handles testing. They ask what each should be permitted to use.

The agent-development skill in Anthropic's plugin-dev toolkit (repository anthropics/claude-plugins-official) lists common sets for the optional `tools` field, which restricts an agent to specific tools. Read-only analysis uses `["Read", "Grep", "Glob"]`. Code generation uses `["Read", "Write", "Grep"]`. Testing uses `["Read", "Bash", "Grep"]`. For full access, an author omits the field or uses `["*"]`.

The inspecting agent's frontmatter would therefore contain:

```yaml
tools: ["Read", "Grep", "Glob"]
```

Emeka assigns the three narrower sets to the matching agents, since the skill recommends limiting tools to the minimum needed.